**Q: Artifacts in the Anthropic Compliance API: which ID do I pass, and how do I get the content?**

A: Pass the ID of an artifact version. The endpoints under `/v1/compliance/apps/artifacts` address artifacts by version, through the `artifact_version_id` path parameter:

```
GET /v1/compliance/apps/artifacts/{artifact_version_id}
GET /v1/compliance/apps/artifacts/{artifact_version_id}/content
```

Without a suffix, the call returns metadata for that artifact version and leaves out the content body. With `/content`, it downloads the content of that version for compliance purposes. Code Artifacts are handled by a separate family of endpoints under `/v1/compliance/apps/code/artifacts`, whose paths use `artifact_id` and `version_id`.